Friday afternoon is blocked out for one job at a company that makes a dance-studio booking assistant: putting the team's own encryption key on a Claude workspace. The developer wants to know what access to request on Monday so that Friday isn't spent waiting.

She is setting up customer-managed encryption keys (CMEK) on Claude Platform on AWS, and three prerequisites belong at the top of her request:

- CMEK is turned on for the organization.
- She has the **Admin** role in the Claude Console.
- She can create AWS KMS keys and set key policies, through `kms:CreateKey` and `kms:PutKeyPolicy`, in the AWS account that hosts the organization.

KMS rights in some other company account don't count toward the third item. These three aren't the whole list: the IAM principal she signs in with also needs its own `aws-external-anthropic` permissions.